The `group_by[]` parameter of Anthropic's Usage and Cost Analytics API decides how report rows are split, and deriving Claude API per-token rates calls for this base pattern:

```
GET /v1/organizations/analytics/usage
  group_by[]=model
  group_by[]=service_tier

GET /v1/organizations/analytics/cost
  group_by[]=model
  group_by[]=service_tier
  group_by[]=token_type
```

Only the cost read takes `token_type` here. Every value of that dimension is the name of the usage field that holds the token count to divide by. Where prices differ by `context_window`, `speed` or `inference_geo`, those dimensions join both reads.